# On-call handoff: a migration waiting on a lock in self-hosted Claude Managed Agents

**System:** self-hosted Claude Managed Agents on Kubernetes, mid-upgrade.

**State at handoff.** `helm upgrade` timed out. The migration, which changes the database schema before the servers start, runs as a Job, and that Job carries on after Helm gives up. Its log keeps repeating `a migration still waits for {lock}`. This line, like `the database ended a migration's wait for {lock}`, means that some other transaction is blocking the migration.

**Please don't rerun Helm yet.** A new attempt restarts any index build that hasn't finished. Check the Job from the terminal where `$server` holds the server Deployment's name:

```bash
kubectl -n cma-server get job $server-migrate
```

**Preferred path.** Give the blocking transaction time to complete. Ending it throws away whatever it hasn't committed.

**If it has to be ended.** Take the `pid` from the log line and run:

```sql
SELECT pg_terminate_backend(<pid>);
```

Should the line carry no `pid`, find the waiting migration's row in `pg_stat_activity` and get the value from `pg_blocking_pids(pid)`. Run `helm upgrade` again once the Job has either finished or failed.

**If the log has vanished.** The migration log can disappear when the Job stops retrying, so during upgrades and rollbacks it is best read while Helm is still waiting. After a failed upgrade with no log left, rerun `helm upgrade` and read the log during the wait.

**If a different failure follows.** Read the logs, fix the cause, and start the new release again. Repeating the migration is safe. A clean log with an unfinished Job may just mean that a large database needs longer, in which case wait for the Job and then rerun Helm.